Files attached to a chat or a project, work done with Claude for Outlook or another Office agent, Cowork activity in Claude Desktop, and the Claude Science beta can all be placed under a Claude Enterprise organization's own key. Snapshots and backups take on that same key. On a Security posture attestation, the key reaches the comments and nothing else. The feature that sets this scope is customer-managed encryption keys (CMEK).